**Q: Need to drop a repo from write access to read-only on a Claude Tag Bundle. What do I send?**

Send both lists to Update Bundle Repositories in Anthropic's beta Organization API: the write-access list without that repository and the read-only list with it.

```
POST /v1/organizations/claude_tag/bundles/{bundle_id}/repositories
```

The endpoint replaces the GitHub repositories that the Bundle grants Claude write access or read-only access to, and it treats each list separately. A list you leave out is unchanged, while null or an empty list clears it, so moving a repository from one list to the other requires both. Any entry that a list does not already hold must be available to the organization. An update of a Bundle that is managed in claude.ai returns 400.